Once a status note has been printed to the terminal, the author of a DNS-cleanup command-line tool treats it as spent and sends only the tool call back to Claude Opus 5.5 on the next round.

That drops something Claude uses. The note is a progress update, which the Messages API returns as its own thinking block right before the tool call it introduces. Its text appears when `thinking.display` is `"updates"` and the beta `thinking-display-updates-2026-08-18` is sent. The printed text is a summary, and the block itself gives Claude its full note on the next request. The rule matches any other thinking block: add the whole response to `messages`. In Python, where `response` is the latest reply:

```python
messages.append({"role": "assistant", "content": response.content})
```

The user message holding the `tool_result` follows it.